tumblr-correction-review is an Agent Skill in the "Tumblr Posts Skills - Automations.app" plugin, listed in the Claude marketplace on claude.com. The listing describes it as drafting accurate Tumblr corrections, clarification posts and community notices. Those drafts come with transparent attribution, dates and next actions. The plugin's listing counts 14 skills in all, this one among them.